A homeowners' association portal holds bylaws as PDFs and meeting notes as plain text. Its developer has been gluing labels and background remarks into the prompt, and residents want answers tied to the actual wording.

The `document` content block of the Claude Messages API covers both kinds of Files API upload: PDF (`application/pdf`) and plain text (`text/plain`). With every field filled in, it looks like this:

```json
{
  "type": "document",
  "source": {
    "type": "file",
    "file_id": "file_011CNha8iCJcU1wXNR6q4V8w"
  },
  "title": "Document Title",
  "context": "Context about the document",
  "citations": {"enabled": true}
}
```

Three of these fields are optional: `title`, `context` and `citations`. The portal can put its label in `title` and its background remarks in `context`, while `citations` set to `{"enabled": true}` turns on citations. Formats such as .docx and .xlsx aren't supported by this block.